Ravi supervises a housing clinic. He wants students to borrow a tool from another legal plugin when a client brings in a subpoena, and he wants them pointed to the Housing Court's standing orders. Two sections of a guide written by `/legal-clinic:build-guide` (legal-clinic plugin, Anthropic's claude-for-legal repository) hold these.

Cross-plugin checks is a three-column table: the skill in `plugin:skill` form, when students use it, and the supervision wrapper, meaning the review applied around it.

```markdown
| Skill | When students use it | Supervision wrapper |
|---|---|---|
| [plugin:skill] | [situation] | [wrapper] |
```

Ravi's row could name `litigation-legal:subpoena-triage`, with the student drafting the response plan and Ravi signing off.

Local rules and jurisdiction lists the courts, taken from CLAUDE.md or added for the practice area, followed by pointers to practice-area-specific local rules and forms. His standing orders go there.